The `logging` module from Python's standard library receives the full exception, stack trace included, whenever a tool raises an unhandled exception under the Claude Python SDK's tool runner. The tool runner is the beta helper that executes tools as Claude calls them. This behavior belongs to Python alone. None of the other SDKs writes a log entry for a failed tool, so in those languages the tool function has to catch the exception and log it before returning or rethrowing.